Before approving a new tool for his team, an engineering manager named Tobias wants a plain inventory of what comes with it. His company uses Remote, and both developers and finance staff have asked for access from Claude.

The Remote.com plugin for Claude includes eight skills, each a named part of the plugin. Five carry the `remote-api-` prefix: `remote-api-auth`, `remote-api-forms`, `remote-api-integration`, `remote-api-onboarding` and `remote-api-webhooks`. The other three are `remote-payroll-and-payslips`, `remote-reporting` and `remote-time-off-workflow`. Tobias can find all eight under "What's included" on the plugin's Claude marketplace listing, which describes the plugin as reaching Remote's HR, payroll, contractor, time-off and expense tools from Claude Code via the Remote MCP server.